Four sticky notes sit on the desk of an engineer at a museum audio-guide company, each naming a task for getting alerts about risky agent sessions. He doesn't know how to order them.

On self-hosted Claude Managed Agents, those alerts come from risk detection, which emails people when a daily check finds new high-risk sessions or when it pauses an agent. The tasks go in this sequence:

1. Upgrade every server to a release that includes risk detection.
2. Set up email once, on the server: SMTP settings, the password if sign-in is needed, and a restart.
3. Send a test email to each recipient with `cma-server check-mail`.
4. Turn on risk detection for the agents.

Email has to be in place before the final step. The restart in step 2 fails any check that is running at that moment.